**Why does the regulatory-legal setup interview start by asking what matters to me instead of just turning on alerts?**

The opening is deliberate. The cold-start-interview skill of the regulatory-legal plugin (the Regulatory Counsel Plugin in Anthropic's `anthropics/claude-for-legal` GitHub repository) has Claude begin by saying it will watch your regulators and tell you when something moves. It then names the problem with that promise, which is that something moves every day. The scripted line reads: "I need to know what actually matters to you so I'm not crying wolf." The interview goes on to learn which regulators you watch and what counts as material for you, so that the monitor surfaces signal instead of noise.